Writing a power with `^` failed, and rewriting it with `**` succeeded. Agents in the sample report of the Claude Cookbook's "Tool evaluation" recipe (September 2025, model set to `claude-sonnet-4-6`) went through that sequence when they reached for the caret first, got an error and had to call the tool again. The cause is that the recipe's example `calculator` tool follows Python syntax for exponentiation. This expression from the quadratic task uses `**` twice and returned 0.3333333333333333:

```python
(-(-7) - ((-7)**2 - 4*3*2)**0.5)/(2*3)
```